**A provider test and an update, both due before February 16, 2027**

Version 19.9903.1 or later on every device, plus confirmation that the provider reviews Claude's actions for each selectable model: these are the two tasks facing an administrator who runs Claude Desktop on 3P against the Claude API. The deadline is February 16, 2027, at 10 AM Pacific Time, the moment Claude Code stops reviewing actions with its built-in safety check. Completing both in time is what keeps Auto mode working afterward.